# Troubleshooting: "I Keep Telling Claude the Same Things"

**Symptom:** Each new conversation in Claude begins with background you have already given. Four features address this, and the right one depends on what you are repeating.

**You re-upload the same files or restate the same rules for one piece of work.**
Create a Project. A Project is a home for a single ongoing effort. Add the files Claude should always have on hand and write a few lines of instruction, such as the brand voice, the format or things never to forget. Each conversation inside the Project begins with that knowledge.

**You explain who you are or how Claude should talk to you, whatever the topic.**
Fill in Instructions for Claude, a short note in Settings. It covers things like your identity, what Claude should assume and how it should address you. You write it once, and it applies to every conversation.

**You expected Claude to recall your team, your projects or your working habits from earlier chats.**
That is Memory, meaning what Claude remembers about you across conversations. It fills in as you go. If it isn't on yet, turn it on in Settings. You can read or edit its contents whenever you like.

**You describe the same procedure, tone or format whenever a certain task comes up.**
Save it as a skill. Skills are stored instructions for work that you do the same way each time, and they include a tone or format you want on demand. On most paid plans there is a second route: record yourself doing the task once in the Claude desktop app and keep the recording as a skill.

**Scope at a glance:** a Project covers conversations inside it, Instructions for Claude covers all of them, Memory builds up over time, and a skill serves a recurring kind of task.